**Getting a sibling package's skills in a Claude Code session**

Suppose you work in `packages/api/` and want the skills defined in `packages/shared/`. A session started there already sees skills from four places: its own directory, each parent directory through the repository root, the user level, and the enterprise level. A sibling package is not a parent, so its skills are not among those four sources. Passing the sibling to `--add-dir` at launch, as in `claude --add-dir ../shared`, loads its skills too.